**Our search index isn't built yet. Can I start on the citation UI anyway?**

*The retrieval team is weeks out, and I'd love real Claude citations to develop against.*

Yes. Placing `search_result` blocks directly in a user message is useful for testing and development, because nothing has to be retrieved. Write a few results by hand, each with a `source`, a `title` and a `content` array of text blocks, and set `"citations": {"enabled": true}` on all of them. Add your question as a text block and send the request to the Messages API with a supported model such as `claude-opus-5-6`.

The citations have the same `search_result_location` form that you get when results arrive from a tool call, so your rendering code carries over. This shortcut doesn't apply to Managed Agents, which takes search results only in tool results.